**Q: I manage a small team of research associates, and I'm wondering whether the Benchling integration in Claude helps people at the bench, people like me who plan the projects, or neither.**

Both groups are among its intended users. For bench scientists and research associates, the Benchling integration in Claude is a way to quickly find and summarize the right data, whether it sits in Benchling or in external sources, and use it to decide the next steps in their experiments. For team leads and project managers, it offers concise summaries of ongoing work and shows how that work aligns with external findings, which helps guide project planning. Each person sees only the data their Benchling permissions allow.